**The tunnel page only shows "Tunnel token." Which compromise steps apply?**

*The Claude Enterprise MCP tunnel compromise steps branch on a banner or a Beta token, and my page has neither. What now?*

An organization that doesn't have access to MCP tunnels sees a **Tunnel token** on the tunnel's page in place of a banner or **Beta token**. What you can do with that token determines your branch:

- **Its value can be shown:** follow the steps for a tunnel whose banner says "This is a beta tunnel."
- **It can only be rotated:** follow the steps for a **Beta token**.

The branch matters later. For example, the step where the Owner revokes setup and connect tokens is skipped for "This is a beta tunnel."